Call History Modernization is a migration scenario in the Zoom Phone skill of the partner-built Zoom plugin for Claude, part of Anthropic's `knowledge-work-plugins` repository. It moves an integration from legacy call log fields to call history/call element IDs. The scenario attaches a condition to the move: backward compatibility is maintained for old records while the migration is carried out.